A project in the Claude desktop app keeps context attached to a regulatory working folder, the local folder that holds a regulation, product descriptions and current policies for Claude Cowork. After the folder is selected with Add folder, saving it as a project means the product context, instructions and memory stay attached for the next rule that comes out.